**The Connectors entry in WSL sessions with a third-party provider**

The **Connectors** entry in the **+** menu depends on the app version when Claude Code Desktop uses a third-party provider and the session runs inside a WSL 2 distribution on Windows. Before Claude Desktop v7.37095.0 the entry is grayed out, and from that version on it can be used. On an earlier version, select **Help > Check for Updates…**, or ask an administrator to update Desktop if that item isn't there. A Microsoft Store install is updated in the Store.